**A teammate got "not found in any configured marketplace" and I got "not found in any marketplace" for the same Claude Code plugin. Are these two different problems?**

They're the same situation worded differently by two commands. In both cases the plugin name was given without an `@marketplace` suffix, and none of the registered marketplaces (the catalogs Claude Code installs plugins from) has that plugin.

Typing `/plugin install <name>` in a Claude Code session produces:

```text
Plugin "<name>" not found in any marketplace
```

Running `claude plugin install <name>` in the shell produces:

```text
Plugin "<name>" not found in any configured marketplace
```

So your teammate used the shell command and you used the slash command. Either of you can retry with the marketplace named, as `<name>@<marketplace>`.